Staging and production for a film studio's subtitle-drafting tool are separate self-managed Kubernetes clusters, and both report the address `https://kubernetes.default.svc.cluster.local` as their token issuer. The engineer connecting them to Claude plans to paste both clusters' keys into a single entry.

Workload Identity Federation (WIF) calls that entry a federation issuer. In `inline` JWKS mode, it holds the keys that validate token signatures, and Anthropic only compares `issuer_url` with the token's `iss` claim, never contacting the URL. When several clusters share an issuer URL, scope each inline issuer to one cluster.

Run `kubectl get --raw /openid/v1/jwks` in each cluster and register the contents of its `keys` array as its own issuer:

```json
{
  "name": "subtitles-staging",
  "issuer_url": "https://kubernetes.default.svc.cluster.local",
  "jwks": {
    "type": "inline",
    "keys": [{ "kty": "RSA", "kid": "...", "n": "...", "e": "AQAB" }]
  }
}
```

Bind each cluster's federation rules to that issuer only, through the rule's `issuer_id` (`fdis_...`).